To keep a tidy trail, a script at an email-drafting service stamps an internal ticket number onto every JSON file that it writes. Someone proposes reusing the script to answer misuse flags raised on an end customer's Claude traffic on Amazon Bedrock.

The extra field would cost them the answer. In Enterprise Frontier Safeguards (EFS), a Safety Case is the file listing transcripts that automated review flagged, and a response containing fields outside a fixed set is dropped. The allowed fields are `schema_version`, `case_id`, `submitted_at`, `determination`, `policy_categories` and `verdicts`:

```json
{
  "schema_version": 1,
  "case_id": "<id from the Case file>",
  "submitted_at": "2026-12-17T19:12:40Z",
  "determination": "no_violation",
  "policy_categories": [],
  "verdicts": []
}
```

The `case_id` value comes from the Case file. The response is saved as `review-responses/CASE_ID.json` within 7 calendar days of the Case's arrival, and the ticket number stays in the service's own systems.